**Only 20 workspaces returned for my telemetry destination**

*We have far more than 20 on the list. Can I get more per request, and what's the ceiling?*

Twenty is the default page size. The Claude API's List Telemetry Destination Workspaces endpoint, in the beta organization endpoints, takes an optional `limit` query parameter that sets how many entries each page holds. It accepts values from 1 to 1,000, and it falls back to 20 when you omit it. This request asks for the maximum:

```bash
curl "https://api.anthropic.com/v1/organizations/telemetry_destinations/$DESTINATION_ID/workspaces?limit=1000" \
    -H 'anthropic-version: 2026-10-21' \
    -H "Authorization: Bearer $ANTHROPIC_API_KEY"
```

If more entries remain, the response's `next_page` holds a cursor that you pass as the `page` query parameter to fetch them.